**I'm new to this and sketching a doctor-visit app on Android. In the Zoom plugin's telehealth example, I assumed the patient and the provider get the same set of buttons. Is that how it's described?**

No, the controls are specific to the role. The Zoom plugin, a partner-built Claude plugin in Anthropic's knowledge-work-plugins repository, outlines a "Telehealth mobile room" scenario in the Android guide of its `video-sdk` skill, which covers the Zoom Video SDK. In that scenario the app renders role-specific controls for mute, video and share. The scenario also says how the two people get into the same room: the patient and the provider join by appointment topic.